**Is there a plugin that shows me how I've been using Claude Code?**

Yes. Session Report is a plugin listed in the Claude plugin marketplace on claude.com, and its job is to generate a report of Claude Code session usage. The output is an HTML report that the listing describes as explorable. Its subject matter is tokens, cache efficiency, subagents, skills, and the most expensive prompts. To produce it, Session Report draws on the local transcripts in `~/.claude/projects`. The marketplace page for the plugin is at https://claude.com/marketplace/plugins/session-report, and it includes a link for viewing the plugin's source.